Leo builds internal tools for a design studio and spends his day in his code editor. His new asset-lookup server requires a login, and he would like to try connecting from the editor he already has open rather than from a terminal command.

Visual Studio Code can act as an MCP client, so it can be used to test an OAuth-protected MCP server that runs over HTTP. Leo does three things:

1. He opens the Command Palette and runs **MCP: Add Server**.
2. He chooses HTTP.
3. He enters the server's URL, which for his local server is `http://localhost:3000/mcp`.

This is an alternative to the MCP Inspector's command-line mode, which runs the login flow and calls a tool and needs Node.js 22.23.4+, 24.22.1+, or 26.12.1+.